**The Claude Code hook field that does nothing**

Someone trying to hide a Claude Code hook's output might look through the universal JSON fields, the ones accepted on all events, and pick the one whose name suggests silencing. That attempt won't work: the field has no effect whichever value the hook prints for it. It defaults to `false`, and its name is `suppressOutput`.